Fallback credit is a Messages API beta that lowers the cost of retrying a refused Claude request on another model, and its model support differs between the two Bedrock offerings. Amazon Bedrock has it for Claude Fable 5.1, Claude Mythos 5.1, Claude Fable 5, Claude Opus 5.5, Claude Opus 5, and Claude Sonnet 5.5. Amazon Bedrock (bedrock-runtime) has it for Claude Fable 5.2, Claude Opus 5.6, and Claude Sonnet 5.6.